Reviving a years-old Claude API prototype often means finding a model ID that is no longer available. Jul 21, 2025 was the retirement day for both Claude 2.0 (`claude-2.0`) and Claude 2.1 (`claude-2.1`). Among early Haiku models, Apr 20, 2026 was the date for Claude Haiku 3 (`claude-3-haiku-20240307`) and Feb 19, 2026 for Claude Haiku 3.5 (`claude-3-5-haiku-20241022`). Platforms that share the Claude API's schedule retired them on those days too, while Amazon Bedrock and Google-managed Google Cloud keep their own calendars.